**So we've got offices in London, Frankfurt and Singapore, and I'd love for each office's Claude Desktop traffic to hit a nearby endpoint. Can one config do that, or what's the recommended setup?**

For Claude Desktop on third-party (3P) with Google Cloud's Agent Platform or Amazon Bedrock, deploy a distinct MDM (mobile device management) configuration profile for each geography. Each group of users then sends inference requests to an endpoint in its own region. Both providers offer Claude models in the EU, UK, and Asia/Pacific regions, which covers your three offices at the broad level. Before writing the profiles, check your provider's model-availability documentation, since it holds the current list of regions.